**Briefing: questions and answers on Starburst's `readOnlyQuery` tool**

*What is `readOnlyQuery`?*
It is the only tool named in the Claude marketplace listing for Starburst on claude.com. The tool belongs to the Starburst MCP server, a Model Context Protocol server, which is a program that makes tools available for Claude to call.

*How is the tool described?*
The listing's wording is: "The Starburst MCP server exposes a secure, read-only SQL tool for Claude." SQL is the language used to query structured data. Read-only means the tool is for retrieving data, and the listing names no tool for writing or modifying it.

*What is it used for?*
By the listing's account, the server lets Claude discover data under governance, take lightweight samples and execute analytical queries, and it does so across Starburst catalogs, the groupings through which data is reached in Starburst.

*Do access rules and limits still apply?*
Yes, according to the listing. It states that the server enforces existing permissions along with timeouts and result-size limits while the discovery, sampling and query work goes on. A timeout limits how long a query runs, and a result-size limit caps the amount of data returned.

*What comes back from a query?*
The listing describes the output as "compact, structured results for effective AI agent workflows." An AI agent workflow is one in which a model uses tools over the course of a task and works with what those tools return.